To keep a single agent run from spending more than $5 in the Claude Managed Agents beta, give the session a hard limit at creation with the amount "500", since the unit is cents and not dollars. The setting is `budget`. Reaching the limit pauses the session with `budget_reached`. Work picks up again after the budget is either removed or changed.